A graduate weighing a job offer from a community organization in South Australia wants to know how big her prospective employer is and where its money comes from. She had assumed it ran a few gyms.

Anthropic's Claude case study on YMCA South Australia describes something larger. The organization is a nonprofit social enterprise that delivers recreation, aquatics, gymnastics, children's services and allied health programs across more than 65 locations in South Australia. It has around 1,250 staff. Its annual revenue is over $50 million, and that money comes predominantly through government contracts. The case study adds that the corporate services team is small relative to the network it supports, which is the background to the organization's use of Claude for Nonprofits.